**Q: Aren't `too_many_requests` and `max_uses_exceeded` just two names for the same thing? Both show up in our Claude web search logs.**

They refer to two separate limits on the Claude API's web search tool. `too_many_requests` tells you that the rate limit was exceeded. `max_uses_exceeded` tells you that Claude went beyond the maximum number of web search tool uses, which you cap per turn with the optional `max_uses` parameter on the tool:

```json
{"type": "web_search_20250305", "name": "web_search", "max_uses": 5}
```

With this definition, a sixth direct search in the turn comes back as `max_uses_exceeded`, and failed searches count toward the five. Both codes arrive as the `error_code` value inside a `web_search_tool_result` block in a 200 response, so log them separately.